Anthropic's part of security in Claude Managed Agents (beta) is the same in every environment: it secures what it runs, namely session and work queue integrity, multitenant isolation, and agent-context minimization. Self-hosting sandboxes adds duties for the developer. You take on hardening the image, controlling network egress, storing and rotating the environment service key, isolating untrusted workloads, limiting tool permissions, handling log retention, and cleaning up leftover memory store copies.